Personal connectors in a channel are a user's own connectors that Claude Tag can use inside a Slack channel. Claude uses them only for that user's own tasks, and only after the user allows it. The work runs with that user's permissions and is recorded under their name. Requests that other people make to Claude in the task's thread run with the channel's own access, never with that user's connectors.